A computer use agent in the Claude API needs one short entry in its `tools` array:

```json
{
  "tools": [{ "type": "computer_toolset_20260801" }]
}
```

The entry has no `name` and no display dimensions. Coordinates are expressed in the pixel space of the screenshots that the developer's application returns. To switch off individual actions, the developer uses the entry's `configs` field. The snippet shows only the `tools` array and omits the rest of the request.